`issuer_url` is a field of `BetaFederationIssuer`, the Claude API's beta object for an external OIDC identity provider that an organization trusts for the RFC 7523 jwt-bearer grant. Its value must match the `iss` claim of the JWT exactly. As an example, an issuer named `github-actions` has these values:

```json
{
  "issuer_url": "https://token.actions.githubusercontent.com",
  "name": "github-actions"
}
```